Who created a Compliance Access Key, what it may read and whether it is active can all be looked up without exposing its secret, which the listing always leaves out. The creator's user ID is in `created_by_id` (possibly `null`), permissions are in `scopes`, and status is in `is_active`. Alongside them are `id`, `name`, the `created_at` and `expires_at` timestamps, and a `type` of `compliance_api_key`. These records are the `api_keys` entries of the Compliance API's effective organization settings response.